Opus 3, whose model ID is `claude-3-opus-20240229`, was retired from service on January 5, 2026, and requests to it began returning an error. Anthropic recommended Claude Opus 4.5 as the upgrade, citing significantly improved intelligence at a third of the cost. An exception existed for researchers, who could request ongoing API access to Claude Opus 3 through the External Researcher Access Program. In a separate change, the deprecation of Claude Haiku 3.5 was announced on December 19, 2025.